**What to keep out of logs when using Claude compaction in C#**

Logging or displaying every block of a response is unsafe once the Claude API's compaction beta is switched on, because the content of a compaction block may include secrets. A C# loop over a `BetaMessage` should detect that block and record at most whether it has content. In the Anthropic C# SDK, the value to keep off screens and out of log output is the `Content` property of `BetaCompactionBlock`.

```csharp
foreach (BetaContentBlock block in resp.Content)
{
    if (block.TryPickCompaction(out BetaCompactionBlock? compaction))
        Console.WriteLine($"compacted: {compaction.Content is not null}");   // flag only
}
```